**`errors.jsonl` and timed-out attempts**

`errors.jsonl` is the sidecar file in which an eval harness for the Claude API records attempts that never produced a scorable output, each with a failure class. Timeouts are one such class. When the per-case wall-clock ceiling fires (the hard limit on the total time a case may take), the attempt is written to `errors.jsonl` as a timeout. It is never scored as a zero, and it stays out of `results.jsonl`, the file for rows that did produce output.